Udemy Business has a listing in the Claude plugin marketplace, found at claude.com/marketplace/plugins/udemy-business. The listing describes the plugin with the tagline "Search and explore skill-building resources." An "Add to Claude" link on that page lets a user add the plugin to Claude. The listing's description calls the offering Udemy Business MCP.